On a ferry-timetable assistant, one colleague reworded an agent's file while another changed a memory store's description directly through the Claude API. Ingrid, who runs the sync, wonders whether she has to keep a manual log of such changes.

The `ant apply` CLI command (version 1.30.0 or later) detects both kinds using its lockfile, `claude-lock.json`. Local edits are found through `hash`, a fingerprint of what the command last sent, which lets a later run notice the reworded agent file.

Edits made outside the files are found differently, depending on the resource kind. For an agent or a skill, `ant apply` compares the recorded version with the current one. For any other resource (an environment, memory store, deployment or vault), it compares the `updated_at` timestamp recorded in `stamp`. The memory store change falls under the timestamp check. Both checks rely on what the lockfile records, so it must be committed.